**Always allow** is a choice on the approvals for designs and slide decks in Code sessions in Claude Desktop on third-party (3P) 20.3155.0 or later. In **Manual** mode, Claude asks before it creates a design or deck and before it saves files to one, and scheduled runs in Code have the same approvals. Choosing **Always allow** for saves also covers files from the session's folders. After Claude has saved a design or deck in the session, it can make small changes without asking, but it still asks before some changes, such as uploading an image or a font.